**Q: Outline of a skill made with data-context-extractor? Just want to know what's in it and in what order.**

The template that the data-context-extractor skill uses to generate a company's data analysis skill has nine headed sections. The skill is part of the data plugin in Anthropic's anthropics/knowledge-work-plugins repository. In order, the sections are:

1. SQL Dialect
2. Entity Disambiguation
3. Business Terminology
4. Standard Filters
5. Key Metrics
6. Data Freshness
7. Knowledge Base Navigation
8. Common Query Patterns
9. Troubleshooting

They follow the frontmatter and a title of the form `# [COMPANY] Data Analysis`. The template's Customization Notes say to remove unused sections, so a finished skill may contain fewer than nine.